**Scope of ZDR enablement**

Legacy ZDR (legacy zero data retention) is switched on at the organization level on three platforms: the Claude API, Claude Platform on AWS, and Claude Models on Google Cloud (Anthropic managed). The Anthropic account team performs the enablement and must do so for every new organization. Other organizations under the same account do not receive ZDR automatically.